**Q: We have a signed ceiling and an egress firewall, so web fetch and MCP calls from our self-hosted Claude Managed Agents sessions are locked down too, yes?**

They aren't. MCP servers, web search and web fetch run on Anthropic's side, so neither your firewall nor the ceiling in the openshell-policy quickstart (the signed cap on a sandbox's network access) limits them.

The quickstart handles this at admission instead. A session that has any of these is refused unless its profile, the definition for that kind of agent, accepts them. The check runs when a work item arrives, and it looks at the agent as the API reports it. Per the README's status table, this admission check has been exercised by tests only.